The Messages API on Claude Platform is an Eligible Service under Anthropic's Business Associate Agreement (BAA) for HIPAA-ready API organizations. Six of its features are covered, under versions of the BAA accepted after 4/1/26: prompt caching, structured outputs, memory, web search, the bash tool and the text editor tool. The list is exhaustive, so a Messages API feature that does not appear on it is not covered.